With `client.messages.count_tokens`, the Anthropic Python SDK counts a file by treating its contents as the `content` of a user message. The code opens the file, reads the text into that field, and takes the result from `input_tokens` on the response. The example counts `CLAUDE.md` for `claude-opus-5-6`; pass whichever model ID will be used for inference, because counts are model-specific.

```python
from anthropic import Anthropic

client = Anthropic()
resp = client.messages.count_tokens(
    model="claude-opus-5-6",
    messages=[{"role": "user", "content": open("CLAUDE.md").read()}],
)
print(resp.input_tokens)
```